**Q: I already switched PR Steward off, but it's still pushing to open PRs. Did I do this in the wrong order?**

Yes, the label comes first. PR Steward keeps working for a time on pull requests that have the `claude-pr-steward-watching` label, even after it's turned off. To stop it there as well, remove that label from the affected pull requests and then turn off PR Steward on the **Claude Ship** page.

Since you turned it off first, remove the labels now, and that stops PR Steward on those pull requests. The exception is a GitHub organization that's linked to more than one Claude organization, where removing the labels afterward isn't a way to stop it.